**Q: My understanding is that Claude can edit Clarify records through the plugin but has nothing for custom objects or fields. True?**

That's mistaken. Clarify, a CRM plugin listed in the Claude marketplace, includes four tools for exactly those things. For custom objects there are create-custom-object and update-custom-object. For fields there are create-or-update-fields and delete-fields. The two pairs are arranged differently: custom objects have one tool for creating and another for updating, while fields have a combined create-or-update tool plus a deletion tool. All four appear in the same tool list as the record tools, such as create-records and update-records, and the tool named get-schema.